# Questions about running a scan with the Claude Security plugin

**Can I see what a scan is doing while it runs in Claude Code?**
Yes, in a terminal session on Claude Code v2.1.292 or later. Starting a scan makes the plugin's mod open a live view in a pane or in a band above the prompt.

**How do I get the view out of the way?**
`Ctrl+X X` reduces the pane to a band, and repeating it hides the band. Entering `/claude-security-view` during the scan reopens it. To switch it off, enter `/plugin configure claude-security` and change **Live scan view**.

**My scan stopped with no report. Must I start over?**
Only if the session says that safeguards stopped one of the scan's agents. In other cases, enter `/claude-security continue the scan` in the session that ran it, resuming that session first if you closed it. Your checkout and the scan's `CLAUDE-SECURITY-<timestamp>/` directory must stay unchanged.

**Does a `low` scan verify findings less carefully?**
No. Scan effort sets depth, and independent verification is the same at `low`, `medium`, and `high`. A `low` scan is a quick first look that skips the architecture map when scanning a codebase. The default is `medium`, and `high` adds more vulnerability hunting in the same code on top of what `medium` does.

**How can I tell later what a report covered?**
Open the revision stamp, `CLAUDE-SECURITY-REVISION-<commit>.json`, in the results directory. It notes the scanned commit, the scan effort, whether uncommitted changes were in the scanned tree, and how thoroughly the run was verified. For code outside version control, `UNVERSIONED` takes the place of the commit.